Finishing a Helm install of an MCP tunnel doesn't make the key used for it disappear. Helm writes the key into its release history Secrets, and it remains recoverable from the cluster for as long as it goes unrevoked. In Claude Enterprise, the credential in question is the Tunnels API key. Anyone who installed a research preview tunnel with one should ask an Owner or Primary Owner to revoke it ahead of migrating, and repeat the request whenever such a key gets used again.